# Glossary: terms you meet when a Claude message thread compacts

These entries cover threshold compaction in the Claude Messages API (beta header `compact-2026-01-12`) on a message thread (beta header `message-threads-2026-08-12`). Threads accept it on the Claude API, Claude Platform on AWS, and Claude in Microsoft Foundry.

**Trigger.** The input-token count at which the API stops to summarize older context. The default is 150,000 tokens. On a thread, the `compact_20260112` edit must set `pause_after_compaction` to `true` and omit `instructions`.

**`compaction` block.** The content block that carries the summary. Its presence is the dependable sign that the trigger was reached. `stop_reason` is usually `"compaction"`, but it reads `"refusal"` when safeguards blocked the summary, so a test of `stop_reason` alone misses cases.

**Null block.** A `compaction` block whose `content` is `null`. The API reached the trigger and stopped, but wrote no summary. It stored nothing from that request, so the thread procedure for continuing after a refusal does not apply, even with `stop_reason` `"refusal"`.

**Empty restart.** The result of creating a thread from a null block. The API ignores the block, reports no error, and the new thread holds none of the conversation. With the `compact-2026-09-04` beta header, the same request fails with a 400 error. Inspect `content` first in either case.

**Running call.** An async tool call can have several `tool_result` blocks. It is running at a `compaction` block when the latest of them before the block has `status: "running"`. Earlier results don't decide it.

**Your copy.** Your own record of every message you sent on the thread, including the request that reached the trigger. Search it for running calls after you check the block's `content` and before you create a new thread.